**Best practices for custom security scan instructions**

The Claude Code Security Reviewer Action's documentation lists five best practices for custom security scan instructions, the extra vulnerability categories that an organization adds to the audit:

1. Be specific: describe clearly what constitutes each vulnerability.
2. Include context: explain why something is a vulnerability in your environment.
3. Provide examples: where possible, describe specific attack scenarios.
4. Avoid duplicates: check the default categories to avoid redundancy.
5. Keep it focused: add only categories relevant to your codebase.